Telling a rate limit apart from an overload matters to PHP code that handles Claude API failures differently by kind. The two cases carry the strings `"rate_limit_error"` and `"overloaded_error"`, and further error types exist. The Anthropic PHP SDK puts this classification on the exception it throws: the `->type` property of `APIStatusException`, in the `\Anthropic\Core\Exceptions` namespace.